A product manager at a streaming service has just learned, through Claude, how many subscribers cancelled in the spring. Her next question depends on that one: she wants the same figure broken down by plan. She would rather not restate the time period and definitions from scratch.

The Databricks Genie connector, which lets Claude put natural-language questions to Genie over MCP, supports this with a conversation id, an identifier for an exchange with Genie. Passing a conversation id along with a new question lets that question be asked as a follow-up in the same context as the earlier one. For the product manager, her breakdown by plan is sent with the conversation id of the cancellation question, so Genie takes it up in the context that the first question set.